For a Zoom Meeting SDK Web app that needs SharedArrayBuffer (shared memory in JavaScript) across all browsers, the partner-built Zoom plugin in Anthropic's knowledge-work-plugins repository advises sending `Cross-Origin-Opener-Policy: same-origin` and `Cross-Origin-Embedder-Policy: require-corp` on every server response. Third-party iframes or other content lacking CORS headers may break as a result. The plugin calls this approach the industry standard and lists it first, as its recommended method, under the name Cross-Origin Isolation.